# Design note: console access for a team that runs risk detection

**Context.** Our agents run on a self-hosted Claude Managed Agents server and work with code and internal systems. We use risk detection, the feature that has Claude Haiku 5.5 review new or changed sessions every day and report acts such as credential misuse or data exfiltration. This note records how people reach the server's console and what they do when a review is missing.

**Decision 1: treat console sign-in as a setup task.** The console on a self-hosted server has sign-in that we set up. The guide "Use the console on your server" covers that setup and explains who sees what. We read it before inviting teammates, so that nobody has to guess what a given person can view.

**Decision 2: give on-call engineers a way to check on demand.** The **Run check** button is in that console, and it starts a check without waiting for the daily one. Each check is billed to our organization, and it sends the content of every reviewed session to our inference provider, including any credential that appears in a tool result.

**Decision 3: send missed checks to the existing guidance.** If an expected check never ran, the on-call engineer opens risk detection troubleshooting, which lists a check that didn't run among the problems it helps fix. We don't maintain a separate procedure for this.

**Decision 4: name the administrators.** With automatic pause turned on, the server pauses an agent when a check finds three or more high-risk sessions in 24 hours. The agent remains paused until an administrator resumes it. Because a pause stops running sessions, we will read findings for a while before turning this on.